Sidekick's agentic loop for analytics, as Shopify's Andrew McNamara described it in Anthropic's Shopify case study, starts with a merchant's question. McNamara said: "Now they just ask Sidekick and it can combine other aspects of Shopify—look up certain products, write analytics queries, then use that information to write an even better or more contextual analytics query." Sidekick is Shopify's AI-enabled commerce assistant, and it used Claude Sonnet 4.5 at the time of the case study.